Poking at raw responses from a trivia-quiz generator, a developer notices an HTTP header that seems to explain why Claude's earlier reasoning vanished, and plans to build all monitoring around it. The header is `anthropic-thinking-prefix-mismatch`. The Claude API attaches it to some responses that report a dropped `thinking` block, or that return a 400 when `prefix_mismatch_behavior` is `"error"`, on models with preserved thinking such as Claude Fable 5.2.

Monitoring must never depend on it. Anthropic has not published this header, it may change or stop without notice, and it can be missed on streamed responses. It works as a second check, used if present. Detection belongs to a diff of consecutive requests, confirmed by the `input_transformations` response field, which the beta header `thinking-binding-controls-2026-08-01` enables and which is the contract.